The team building an equipment-maintenance assistant for factories must run it on Amazon Bedrock. Their wish list: reuse a long manual across requests, reason through hard faults, point to the passages behind an answer, return data in a fixed shape, and run commands and edit files.

Claude on the `bedrock-runtime` endpoint, which serves the `InvokeModel` and `Converse` APIs, supports a feature for each item. The Messages API carries the conversation. Prompt caching handles the repeated manual, using explicit cache breakpoints because the automatic form isn't supported there. Thinking covers the reasoning, citations cover the references, and structured outputs cover the fixed shape. Tool use is supported too, including the Bash tool, computer use tool, memory tool and text editor tool.

For any other feature, the Availability section on its page lists this endpoint as Amazon Bedrock (`bedrock-runtime`).